For 2026, 81% of surveyed organizations intended to take on more complex use cases with AI agents. That intent included developing agents for multi-step processes (39%) and deploying agents for cross-functional projects (29%). The figures describe plans reported ahead of the year, and they come from the survey that Anthropic ran with the research firm Material for the 2026 State of AI Agents Report.